**I assumed I'd have to upload every policy PDF into Claude by hand. Is that still how it works?**

You don't have to upload each file if you use a connector. A connector gives Claude access to a tool your team already uses, such as Google Drive. Once it's connected, Claude can search and read the policies and templates stored there.

Two points matter for access. First, Claude works with the same permissions that you have in that tool. Second, depending on your permission setting, Claude asks for your approval before it takes an action such as changing a record. Check that setting if you want to review such actions before they happen.